A furniture retailer's developer cleared a seasonal-sale Slack channel from Claude and assumed that it would go quiet. A week later someone mentioned Claude there and got an answer, though the earlier remembered context was gone.

This is how inheritance works after a channel removal in the Claude Tag API, which is in beta for Claude Enterprise organizations only. A removed channel has no settings of its own, so it inherits whether Claude is on, for example from its Slack workspace, and removal leaves that inherited value as it was. When the value is off, Claude Tag stays off in the channel. When it is on, Claude Tag answers on the next mention. That mention sets the channel up again with a new ID, no settings of its own, and none of the deleted memory. To keep the channel quiet, the developer should turn Claude off in its settings instead.